**Q: Apart from the chat feature, what else does Claude actually do inside Campfire's accounting software?**

A: Anthropic's case study on Campfire names two capabilities alongside the Ember AI chat interface. One is automated bank reconciliation, which parses bank statements and identifies discrepancies. Bank reconciliation is the accounting task of checking a company's records against its bank statements. The other is intelligent data integration, which merges external data with Campfire records. The example given for it is budget vs. actual analysis, the comparison of planned figures with real results. Campfire integrated Claude to power both capabilities in its platform.